**The first object just landed in our S3 bucket after attaching it to a workspace. That means EFS is fully switched over, right?**

Not yet. Anthropic's servers don't all pick up the change at once, so keep sending only test requests with no sensitive data until 10 minutes after that first new object arrives.

Attaching a customer-owned bucket through the Admin API, in the Enterprise Frontier Safeguards (EFS) beta, tells Anthropic to store the workspace's Sealed Safety Data in your bucket, but it doesn't take effect right away. Until it does, Sealed Safety Data from a workspace that had no safety data bucket might go to Anthropic-managed storage. Count the 10 minutes from the first new object under `slab/` or `safeguards-data/slab/`. That signal is reliable only if no other workspace already sends data to the bucket.